A startup founder named Lucía tells her co-founder that better AI will simply make each employee faster and stronger at their own job, so no planning is required. Her co-founder suspects that more capable agents will change how the group works together and that somebody has to design that.

Both would benefit from "Building Effective Human Agent Teams (Beta)" on Claude Academy. According to the course, many teams are moving from single-player AI, where AI is a trusty assistant for tasks, to multiplayer AI as agents become more capable. It says the shift looks a lot less like "donning an AI super suit" and more like building a human-agent team, and that building such teams requires intention and skill. The two founders can take the 45-minute beta course and revisit whether to plan for the change.